A cloud architect at a federal agency is drawing a chart of every way to reach Claude and the federal authorization level of each. A teammate assumes that anything on Amazon's model service in the United States counts at the same level.

The region matters. FedRAMP is a certification for cloud services, and Anthropic lists three routes at FedRAMP High: Claude for Government, Claude via Amazon Bedrock in AWS GovCloud, and Claude via Google Vertex with Assured Workloads. Bedrock in the AWS US East/West regions supports FedRAMP Moderate. Her chart therefore needs two rows for Bedrock, High for GovCloud and Moderate for US East/West. She can add that Claude Enterprise and the Claude API from Anthropic are not FedRAMP authorized today.